When a new model is released, its published scores reveal little about how it will handle one scientist's particular tasks. A repeatable test made from those tasks gives an answer within minutes, and settling beforehand on how to act upon an improvement completes the method. Claude Academy's beta course AI Fluency for Scientists covers this approach in "Set benchmarks for the progress that matters to you."